Unless the procedure you are following names a particular install to test, verifying a Claude Enterprise MCP tunnel spread over several hosts or clusters means covering all of them. A member of the organization keeps asking Claude to use one of the connector's tools while you watch the proxy log in every location. You are done repeating once a fresh `request completed` line has appeared in the `mcp-proxy` log of each cluster or host.